**Using a finish date as a delete button**

To avoid cleanup chores, the developer of a laundromat machine-availability app gives security sign-offs a finish date, expecting each record to erase itself on that day.

The end date of a Security posture attestation does not work that way. An attestation, made on the Security posture page in claude.ai, records an organization's standing on a security control as fields (value, dates, account) and a comment (the saved written answer). When it reaches its end date or ends automatically, Anthropic keeps both parts.

Anthropic holds the fields and comment until someone clears the attestation or Anthropic deletes them together with the organization. Clearing is therefore the step that the developer needs. It carries a caveat: if an error occurs while an attestation is being cleared or replaced, its comment might stay stored.